**I assumed Claude Fable 5.2, Claude Opus 5.6 and Claude Haiku 5.5 all ship with the same thinking defaults and knowledge date. True?**

They differ. All three use adaptive thinking, where the model decides how much to think, steered by the effort parameter, but the details vary.

Claude Fable 5.2 has adaptive thinking always on, defaults to `high` effort on the Claude API, and has a reliable knowledge cutoff of June 2026. Claude Opus 5.6 also keeps adaptive thinking always on, yet its default effort is `medium` and its cutoff is October 2026. Claude Haiku 5.5 is adaptive without the always-on label, defaults to `medium`, and shares the June 2026 cutoff.

Among these three, Claude Opus 5.6 has the latest knowledge cutoff, and only Claude Fable 5.2 starts at `high` effort.